**Q: I'm registering our SPIFFE trust domain with Anthropic so our services can call the Claude API. How does Anthropic get our signing keys? Do we have to put an endpoint on the internet?**

That depends on which of two modes you pick when you register the issuer with Workload Identity Federation (WIF).

- In `discovery` mode, Anthropic reads an OIDC discovery document from a URL you host. That URL must use HTTPS and be publicly reachable.
- In `inline` mode, you export the JSON Web Key Set (JWKS), the keys used to validate your tokens, and register it with Anthropic directly.

A public discovery endpoint is therefore a prerequisite for `discovery` mode. If you don't run one, export the JWKS and use `inline` registration.